**Q: I work in wealth management. Does Anthropic see Claude's Personal Finance feature as a replacement for advisers, or is there a role for firms like mine?**

Anthropic described a role for firms like yours. In its November 5, 2026 announcement, the company called Personal Finance in Claude, its read-only feature for asking about connected bank and card accounts, "a first step." For life's bigger money decisions, Anthropic said it thinks people are best served by Claude working alongside the licensed professionals and regulated firms they trust.

As of that announcement, Anthropic said it was exploring how to make such an arrangement possible in Claude. It also said it would like to hear from banks, wealth managers, and financial services companies that want to help shape it.